"If we give an assistant access to our file shares, how do we decide what it can actually open, and what it does afterward?" A head of operations at a manufacturing firm raises this before a company-wide AI rollout. Cyera's listing on the Claude Marketplace addresses both halves of the question. Cyera describes itself there as building "the trust layer powering enterprise AI transformation." By its own account, teams use it for two things: to control exactly what data their AI can reach, and to govern what happens next. The first concerns access, and the second concerns the actions that follow once the AI has that data. These are Cyera's claims about its product, made in the present tense of a company that says it "is building" this layer, and the operations head can weigh them on that basis.